Each message to a pest-control dispatcher must produce a call to its `create_visit` function, so the code forces that call. On Claude Opus 5.6 the forced request fails with a 400.

`tool_choice` is the Claude API setting that governs tool use, and its forcing values `any` and `tool` are rejected by Claude Fable 5.2, Claude Fable 5.1, Claude Mythos 5.2, Claude Mythos 5.1, Claude Opus 5.6, Claude Opus 5.5, Claude Sonnet 5.6 and Claude Sonnet 5.5. On these models the developer sends:

```json
"tool_choice": { "type": "auto" }
```

The prompt then names the tool, for example "Use `create_visit` to log this request." Adding `strict: true` keeps the tool's arguments valid against its schema. Structured outputs are the other option, suited to the dispatcher if it only needs the visit details as data.